Syracuse University's rollout of Claude faced two challenges, as Anthropic's case study describes it. The adoption challenge was to convince faculty that AI belonged in the classroom. The data challenge was to prepare decades of institutional information so that Claude could work with it. Jeff Rubin, Senior Vice President and Chief Digital Officer, had taught at Syracuse for 30 years. He said the problem with the lecture model, largely unchanged for over a century, is always reaching every student where they are, and added, "You can't individualize it."